**An inline `lspServers` config for `gopls` in a Claude Code plugin**

This inline `lspServers` config in a Claude Code plugin's manifest, `plugin.json`, runs the language server `gopls` for `.go` files:

```json
{
  "lspServers": {
    "go": {
      "command": "gopls",
      "args": ["serve"],
      "extensionToLanguage": { ".go": "go" }
    }
  }
}
```

The outer key `go` is the server name. `command` holds the binary alone, `args` carries the `serve` argument, and `extensionToLanguage` associates the `.go` extension with the LSP language ID `go`.